The security and compliance questions that wealth management firms raised most often were gathered by Anthropic after the launch webinar for Claude for Financial Advisors. Answering them was the job given to Dor Fledel (Product at Anthropic), who was to go through them one at a time and afterward take questions live. That follow-up session was the October 20, 2026 webinar "Claude for Financial Advisors: Your Cowork Security and Compliance Questions, Answered."